In `FDA-Clinical-Protocol-Template.md`, an asset of Anthropic's clinical-trial-protocol skill, the example text under "Study Records Retention" gives the sponsor two roles. First, it states: "No records will be destroyed without the written consent of the sponsor, if applicable." Second, it makes the sponsor responsible for informing the investigator when the study documents no longer need to be retained. Protocol authors can customize this example wording as needed.